**Q: So Claude Desktop has chat, Cowork, and Code in it, and honestly I can't tell which one I'm supposed to open. How do they differ?**

Anthropic distinguishes the three surfaces of Claude Desktop by the kind of work each one serves. Chat is for quick answers and for thinking through a problem. Claude Cowork is for the work that people would rather hand off. Claude Code is for engineers who want agentic coding without living in a terminal. Anthropic gave these descriptions on June 22, 2026, when it announced that all three surfaces are available in one app to organizations using Claude Desktop through AWS, Google Cloud, and Microsoft Foundry.